A 400 error after inserting an instruction into an agentic loop on the Claude Messages API can come from message order. Putting the instruction after Claude's `tool_use` block but ahead of the matching `tool_result` is invalid, as is any other disallowed position. Moving it to directly after the `user` message holding the tool results, before the next `assistant` turn, satisfies the placement rule for content-carrying mid-conversation system messages, the `role: "system"` entries in `messages`.